**Tracking which runs have not finished**

A client that lists a session's unfinished workflow runs in the Claude Managed Agents beta adds a run when `workflow_run.created` arrives and removes it when `workflow_run.status_ended` arrives. Workflow runs are background executions of multi-agent programs written by the session's agent. Pauses between those two events do not take a run off the list, because an idle run has not ended. Every run in that span, running or idle, is called open.